Sofia schedules a nightly analysis for a delivery cooperative. Her script sleeps for ten minutes and then looks for results, which tells her nothing about progress or failure.

Claude Managed Agents offers an event stream for each session, the running agent instance. Her Python code can iterate over it and check `ev.type`. Text arrives in `agent.message`, and tool calls arrive as `agent.tool_use` or `agent.mcp_tool_use` with the tool in `ev.name`. The function returns on `session.status_idle`. It raises an error on `session.status_terminated`, because the session ended before going idle.

```python
def wait_for_idle(session_id: str) -> None:
    for ev in client.beta.sessions.events.stream(session_id):
        t = ev.type
        if t == "agent.message":
            for block in ev.content:
                if block.type == "text":
                    print(block.text)
        elif t in ("agent.tool_use", "agent.mcp_tool_use"):
            print(f"[{ev.name}]")
        elif t == "session.status_idle":
            return
        elif t == "session.status_terminated":
            raise RuntimeError("Session terminated before going idle.")
```

Calling `wait_for_idle(session.id)` replaces the fixed sleep.